**I got the Activity Feed working in a test Console org with an Admin API key and figured the chat and session endpoints would work there as well. What am I missing?**

A Claude Enterprise organization and a second key type. To test every Compliance API endpoint, set up a Claude Enterprise sandbox organization linked to a Claude Console organization under the same parent. That arrangement lets you exercise both sides:

- the Activity Feed, through an Admin API key
- the chat, file, project, and session endpoints, through a Compliance Access Key, which is created in claude.ai

No special test-mode setup is involved. Test organizations use the same enablement process as production organizations.